When a Claude API response must contain one tool call, neither zero nor several, two settings in `tool_choice` work together. First, choose the type `any` or `tool`, which requires a model that supports forced tool use. Then switch off parallel calls by giving `disable_parallel_tool_use` the value `true`. Under the type `auto`, the same flag would only mean at most one call.